Quarterly progression charts are described as the most valuable kind in an earnings update, and the report should hold 8-12 charts spread through the document. They are meant to follow quarterly trends and draw attention to what changed, including beat or miss outcomes and revisions. Labelling is standardized: "Figure X - [Title]" sits above and "Source: [Source]" sits below. All of this comes from best-practices.md, the guide for the earnings-analysis skill in the earnings-reviewer plugin of Anthropic's anthropics/financial-services repository.